`Anthropic::InputSchema::EnumOf` restricts a tool input field to a fixed set of values in the Anthropic Ruby SDK. It appears as the type in a `required` declaration, inside a structured data class that inherits from `Anthropic::BaseModel` and describes the input of a tool for Claude. Below, `lhs` and `rhs` are `Float` fields, while `operator` is limited to four symbols.

```ruby
class CalculatorInput < Anthropic::BaseModel
  required :lhs, Float
  required :rhs, Float
  required :operator, Anthropic::InputSchema::EnumOf[:+, :-, :*, :/]
end
```